Sensitivity label blocking in Claude's Microsoft 365 connector (Enterprise plans) treats searches and lists differently. Search results omit blocked items only once Microsoft's search index holds the Microsoft Purview label. Before then, a search can return a blocked file's name, or a blocked email's subject, sender, recipients, and date. Mail folder lists leave out blocked email and email whose label can't be determined. SharePoint and OneDrive folder lists still show a blocked file's name, size, modified time, and link.